**A helper on another model ignores the session's effort**

Farida, a data engineer, raises the effort level in her Claude Code session for a difficult migration. She also uses a subagent, a helper agent that Claude hands part of the work to, and hers runs on a different model from the main conversation. After updating, she finds that the helper no longer follows the level she chose for the session.

This was a deliberate change. Claude Code 2.1.317 (November 3, 2026) changed subagents and teammates that run on a different model from the main conversation to use that model's saved effort level, or its default, instead of the session's effort level.

For Farida's helper, the thing to look at is the effort level saved for its own model. The change concerned only subagents and teammates whose model differs from the one in the main conversation.